A startup's backend developer wants to add a company to Salesforce and attach a person to it in a single round trip, but the second step needs an ID that the first step produces. The salesforce-api skill in Anthropic's claude-tag-plugins repository describes `POST /composite` for this. It runs up to 25 subrequests with cross-references:

```
{allOrNone?, collateSubrequests?, compositeRequest:[{method, url, referenceId, body?, httpHeaders?}]}
```

Each subrequest gets a `referenceId`, and a later one refers to a prior result with `@{RefId.fieldPath}`.

The similarly named `POST /composite/batch` would not work for him. It also accepts up to 25 subrequests, but they are independent, with no cross-references and no transaction:

```
{batchRequests:[{method, url, richInput?}], haltOnError?}
```

Batch suits a set of unrelated Salesforce REST API calls, such as several separate reads, while his linked company and person need `/composite`.